**Recognizing a successful Claude Messages API reply**

An identifier that starts with `msg_`, next to `"role": "assistant"` and `"type": "message"`, is what marks the JSON body in the example HTTP 200 response of the Claude Messages API (`POST /v1/messages`). Code that parses this body meets the generated reply under `content`, token counts under `usage` and the model ID under `model`. Three stop-related keys sit at the same level: `stop_reason`, `stop_sequence` and `stop_details`. The remaining top-level keys are `container` and `diagnostics`, along with `id`, `role` and `type`. Together these make up the message object.